`setting_name` links a Security posture control in Claude Platform's Compliance API to the organization's effective settings: it holds the `name` of the entry that the control reads, or `null` if it reads none. Use it for comparisons in code, looking it up in the effective settings of that same organization, because `current_value` and `desired_state` are English display text ("On", "Off") that can be reworded. The lookup may find no entry, and one `setting_name` may appear on two controls.